When a message should reach one participant rather than the whole meeting, the Zoom plugin's Windows Meeting SDK chat example (anthropics/knowledge-work-plugins) changes two settings on the message builder, an `IChatMsgInfoBuilder`. In place of the receiver value 0, which means everyone, it supplies that person's `unsigned int` user ID through `builder->SetReceiver(userId)`. It then labels the message as private by giving `SetMessageType` the value `SDKChatMessageType_To_Individual`.

```cpp
builder->SetReceiver(userId);  // Specific user ID
builder->SetMessageType(SDKChatMessageType_To_Individual);
```